**We don't use GitHub Actions. Our team runs GitLab pipelines, and another group uses HCP Terraform. I assumed the Anthropic Terraform provider's federated CI example only covers GitHub, so are we out of luck?**

No, both systems have their own example in the `anthropics/terraform-provider-anthropic` repository. The `federated-ci-gitlab` example creates a workspace and a service account that GitLab pipelines can act as. Its sibling, `federated-ci-hcp-terraform`, creates a workspace and a service account for HCP Terraform runs on a self-hosted agent. Each one requires an `org:admin` profile. They live beside the GitHub Actions version, `federated-ci`, under `examples/organization/`:

```
examples/organization/federated-ci-gitlab/
examples/organization/federated-ci-hcp-terraform/
```